High-resolution and standard are Claude's two image resolution tiers. Each pairs a maximum long edge with a maximum number of visual tokens, the 28×28-pixel patches Claude processes. High-resolution covers Claude 4.7 and later models, with limits of 2,576 px and 4,784 visual tokens. Standard covers all other models, with limits of 1,568 px and 1,568 visual tokens. On Claude 4.7 and later, high-resolution support is automatic, needing neither a beta header nor any client-side opt-in.